"Model Card", not "System Card", is the wording in the titles of the documents for the Claude 3 and Claude 2 models. The Claude 3 Model Card, at https://www.anthropic.com/claude-3-model-card, documents the Claude 3 models in detail and includes the latest 3.5 addendum. The Claude 2 Model Card, at https://www.anthropic.com/claude-2-model-card, gives detailed documentation of the Claude 2 models.